Priya runs a two-person studio with a private, modified video encoder under GPLv3. She wants a freelancer to fix a bug and a hosting company to run it, and she asks on what terms she can hand them copies.

Section 2 of GPLv3, the license that `THIRD_PARTY_NOTICES.md` in the anthropics/skills repository reproduces for FFmpeg 7.0.2, covers this. A licensee may convey covered works (pass copies of the Program or works based on it) to others for the sole purpose of having them make modifications exclusively for the licensee, or provide facilities for running those works.

Conditions come with it. Priya must comply with the license in conveying all material whose copyright she does not control. The freelancer and the host must act exclusively on her behalf, under her direction and control, on terms that prohibit them from copying her copyrighted material outside their relationship with her.